**I found a header named `output-300k-2026-03-24` in our old Claude Opus 4.8 job. Can I carry it over to Claude Fable 5.1?**

Don't count on it, because Claude Fable 5.1 is absent from the list of models that the header supports. It is a beta header that permits up to 300k output tokens on the Message Batches API, and it covers these models:

- Claude Opus 5.5, Opus 5, Opus 4.8, Opus 4.7 and Opus 4.6
- Claude Sonnet 5.5, Sonnet 5 and Sonnet 4.6
- Claude Haiku 5.5

Claude Fable 5.1's stated maximum output is 128K tokens, which is the limit on the synchronous Messages API. A job that depends on longer single outputs should stay on one of the listed models, using batches and the header.